"On the list" and "not on the list" are the two results when a platform matches a customer who has a direct agreement with it against Anthropic's Enterprise Frontier Safeguards (EFS) eligibility list. A customer on the list is eligible, so the platform can mark their user profile, and the customer has nothing to complete with Anthropic. For a customer not on the list, the platform asks its Anthropic account team and treats them as a customer without EFS until Anthropic approves them.